**One rule for every session**

Noor, a developer-tools engineer, has been copying the same permission rule into a dozen repositories, and it still gets missed when a session starts in a different directory.

With Claude Code self-hosted environments (public beta on Team and Enterprise plans), the place for a hook or permission rule that applies regardless of start directory is `~/.claude/settings.json` on the runner host. The runner, the process that executes cloud sessions, seeds that file into every session. In it, Noor writes `Read` and `Edit` paths as `//` absolute or `~/` home-relative patterns:

```json
{
  "permissions": {
    "allow": ["Read(//opt/style-guides/**)", "Edit(~/scratch/**)"]
  }
}
```

Other patterns anchor at the settings source or the current directory. The runner captures the host's `~/.claude/` once at startup, so she restarts it after editing the file.